A senior reviewer at an advisory firm once caught a peer table in which some companies showed trailing figures and others showed their last full reporting year. She wants to know whether an automated workflow checks for that kind of mismatch.

The `/comps` command in Anthropic's anthropics/financial-services repository, which builds a comparable company analysis, has a quality checklist to complete before delivery. One item requires consistent time periods across the companies: all LTM (last twelve months) or all FY (fiscal year). Either basis is allowed, but a mix fails the item. Another item requires that sanity checks pass, meaning that margins are logical and multiples are reasonable. The repository still leaves the user responsible for verifying outputs, so her own review remains part of the process.